An error classifier in a veterinary clinic's booking agent maps each message text to a single status code, and one message keeps breaking it by arriving with two. The text begins `Requests sent from a sandbox with restricted network access are not allowed to use this endpoint.`

The agent's code calls the Claude API from a `limited` cloud sandbox on Claude Managed Agents (beta, header `managed-agents-2026-04-01`). This message comes with status 403 for requests that create or update a vault or a vault credential. It comes with status 400 for the other restricted calls that fail with 400, meaning those other than fallback credit redemption and `mcp_oauth` credential validation, which have their own messages.

The classifier should read status and text together. In both cases the call must move out of the sandbox. Extending `allowed_hosts` does not help, and `unrestricted` networking should not be used as a workaround.